**Q: A newer version of a server tool is out, and my Claude conversation is still on the old one. Won't defining the new version under the same name collide?**

It won't. With the Messages API's `inline-tools-2026-09-15` beta header, append a `role: "system"` message whose `tool_addition` block holds a different `tool_definition` under the same name. The new definition replaces the earlier one from that position onward. Changing a tool's schema works the same way.

A collision happens only when a definition reuses the name of a different type of tool. That request returns a 400 error with `error.details.error_code` set to `tool_name_conflict`. A newer version of the same tool doesn't count as a different type. If the newer version requires its own beta header, send it on every later request in the conversation.